**Q: I'm new to all this and trying to picture it. If I used Claude Duet through a normal workday, which parts of the app would I run into?**

Anthropic points to three things when it describes a day with Claude Duet: a morning brief, a Tasks tab and one continuous message thread. Claude Duet is Anthropic's app for busy professionals, and in it Claude is a proactive agent, one that comes to you first. A look at such a day, running from the morning brief and the Tasks tab to the single continuous thread, was on the agenda of "Meet Claude Duet: Your Proactive Agent for Work," the live webinar that Anthropic scheduled for Dec 17, 2026.